The report produced by the /signature-request skill, part of Anthropic's Legal Productivity Plugin, ends with two sections: Status and Next Steps. Status takes one of three values, and Next Steps has three entries:

```markdown
### Status
[Sent for signature / Ready to send / Issues to resolve first]

### Next Steps
- [What to expect after sending]
- [Expected turnaround time]
- [Follow-up if not signed within X days]
```

The number of days before follow-up is a placeholder, X, in the template.